A legal team working under EU, UK, Dutch, Australian or another non-U.S. legal system has a required step to complete before trusting this plugin's analysis: editing `.claude/legal.local.md` so that the playbook matches local legal requirements, standard contract terms and compliance obligations. The step is needed because the default playbook examples are based on U.S. positions and on the jurisdictions of Delaware, New York and California. The requirement appears in the disclaimer of Anthropic's Legal Productivity Plugin.